Anthropic API billing is separate from the billing for a Claude plan. A person who already pays for Claude may still be asked by the Claude Console to add credit for API use. The Max, Ultra, and Team plans do include monthly API credits, but those have to be claimed by linking a Claude Console organization to the plan.